A company running Claude Desktop on 3P has built an internal ticketing integration as an MCP server. The platform owner has been emailing setup steps to two hundred employees and answering the same questions all week.

The `managedMcpServers` key pushes MCP servers to all users of Claude Desktop on 3P. Each entry sets a transport of `"http"`, `"sse"`, or `"stdio"`, the connection details, and optionally a `toolPolicy` map that restricts that server's tools.

This key has its own delivery rule. It arrives through Desktop's device management policy or through the `desktop` block of a Claude apps gateway policy. Gateway delivery needs Claude Code v2.1.232 or later on the gateway server. Claude Code has a setting with the same name that takes different fields, so she shouldn't assume an entry written for one works for the other.